**Odd bug: my TypeScript agent uses Claude Opus 5.6 with web search and a Zod schema, and `parsed_output` sometimes holds something Claude wrote before the search ran. What's going on?**

The helper is reading a different block than you expect. For structured outputs, the parse helpers in the Python and TypeScript SDKs take the first `text` block in the response. Once a server tool such as web search is in the request, the response can contain several `text` blocks, and an early one can hold JSON or ordinary text that Claude wrote around the tool call. `client.messages.parse()` then works on that early block instead of the final answer. For these requests, switch to `client.messages.create()` and take the JSON from the last `text` block yourself.